**Per-level misconception notes**

Per-level misconception notes are one of four elements that rule R5 requires in the social studies reference of Anthropic's `k12-lesson-differentiation` skill. They appear in the teacher plan and have three parts: common disciplinary errors specific to each level, a teacher prompt, and a signal for pulling a small group. The notes are sourced from the Learning Commons Knowledge Graph when that material is available and are drafted otherwise.